**"Sandbox required but unavailable" in Cowork on Windows**

"Sandbox required but unavailable" is the start of a message that appears when Cowork tasks fail in Claude Desktop on a managed Windows computer. The cause is in Claude Code's managed settings, which set both `sandbox.enabled` and `sandbox.failIfUnavailable` to `true`. To fix it, remove the `sandbox` block from the Claude Code managed settings that the Windows computers use, whether those come from a `managed-settings.json` file or a registry policy. Cowork still runs shell commands in its own virtual machine.